The presentation pass of the math-olympiad skill, which polishes a proof after it has been verified, outputs a LaTeX-formatted proof. A PDF is produced as well, but only on one condition: `pdflatex` must be available, which the skill detects when `scripts/check_latex.sh` returns 0. In that case it compiles the document with `scripts/compile_pdf.sh`.